The Claude API and Claude Models on Google Cloud (Anthropic managed) offer preserved thinking through both the Messages API and Managed Agents. Preserved thinking determines which thinking blocks from earlier turns Claude can use when they are sent back. On these two platforms, both APIs cover all nine supported models: Claude Fable 5.2, Mythos 5.2, Fable 5.1, Mythos 5.1, Opus 5.6, Opus 5.5, Sonnet 5.6, Sonnet 5.5, and Haiku 5.5.